**Approval for the first file in Claude's file transfers**

File transfers with connectors, the beta feature that lets Claude send files to apps you have connected, include a first-send check. Claude asks for approval before it sends the first file to each app. That prompt appears even in Auto mode and even if the connector's tool is set to "Always allow." Once the first file has gone to an app, Claude may send further files without asking, depending on your permission settings.